A researcher who has validated a vulnerability in Claude Code Action is asked to report it using HackerOne's submission form. HackerOne is the place where Anthropic's security program is managed, and the request applies to any validated vulnerability in the functionality of the action. This reporting route is set out in the security policy, SECURITY.md, of the GitHub repository anthropics/claude-code-action.